**Q: We already pay for seats on our Team plan. Doesn't that cover whatever Claude Tag does in our Slack channels?**

Seats don't cover it. When Claude Tag works in a Slack channel, that channel work draws from your organization's usage balance rather than from individual seats. On a Team plan, nothing runs until usage credits are loaded into that balance.

You can buy credits at `claude.ai/admin-settings/usage`. The Claude Tag setup page may also offer a **Buy usage credits** step, but only when your organization is on a Team or self-serve Enterprise plan, pays by card in US dollars, and has no usage credits. If you skip that step, buy credits before your team starts tagging Claude.